# Questions and Answers Before Adopting the `anthropic` Ruby Gem

**Our application is written in Ruby and needs Claude. Which library fits?**
The Anthropic SDK for Ruby. Its purpose is to let Ruby applications use the Claude API.

**What do we search for on RubyGems?**
Search for `anthropic`. RubyGems is where Ruby libraries, called gems, are published, and the SDK is listed under that name.

**We remember an earlier Ruby SDK for Anthropic. Is there a connection?**
There is. The first Anthropic Ruby SDK was built by @alexrudall, who also donated the `anthropic` gem name that the Anthropic SDK for Ruby now uses.

**One of our services runs Ruby 3.1 and another runs Ruby 3.2.0. Do both qualify?**
Only the second does. The requirement is Ruby 3.2.0 or newer, so the Ruby 3.1 service would need an upgrade first.

**Which license applies?**
The project is under the Apache License, Version 2.0, with an exception tied to its earlier license. It changed from the MIT License, and whatever versions were released before that change remain MIT-licensed. Third-party contributions merged before the change also remain under the MIT License.

**So an old release of the gem did not become Apache-licensed?**
Correct. A version that came out before the switch keeps the MIT License.